A developer compiles his agent into a single executable with Bun, turns on HTTPS decryption in the sandbox, and the program stops at startup with this message:

```
tlsTerminate needs Node, or Bun 1.4 or later (this is Bun 1.3.13)
```

The `network.tlsTerminate` option of Anthropic Sandbox Runtime (srt) needs an `http.Server` that serves a connection passed to it with `emit('connection')`. Node's server does this, and Bun's does from 1.4. On an older Bun, `SandboxManager.initialize` throws before it starts anything, naming the runtime it found. A program made with `bun build --compile` runs on the Bun that built it, so he has to rebuild with Bun 1.4 or later. Without `tlsTerminate`, nothing changes on any runtime.